An operations analyst at a wholesale bakery, Lucía, relies on an agent that starts multi-step runs for ordering supplies. She has to document what a run's plan may draw on, whether throwaway helpers or saved ones.

Her platform team reads that from the `anthropic_beta_agent` data source in the Anthropic Terraform provider, which is in public beta. For a Claude Managed Agents agent, `multiagent.multiagent_20261001.workflows` says whether the agent can start workflow runs. Its `enabled` block has two read-only attributes:

- `inline_agents` says whether a run's plan can define inline agents, which are not saved.
- `predefined_agents` lists the saved agents that a run's plan can use, each resolved to a specific version.

```hcl
data "anthropic_beta_agent" "ordering" {
  agent_id = var.agent_id
}

output "workflow_settings" {
  value = data.anthropic_beta_agent.ordering.multiagent.multiagent_20261001.workflows.enabled
}
```

These two attributes concern a run's plan. The attributes with the same names under `subagents.enabled` concern session threads.